Dr. Adeyemi, an epidemiologist, has three reservations about using AI in her analyses. She would rather not paste in some of her datasets, she cannot verify an answer that arrives with no working shown, and she doubts she could trust a job that she did not supervise step by step.

The stated learning goals of the Claude Academy course AI Fluency for Scientists (beta) match these concerns one for one. The course teaches learners to get help analyzing sensitive data without sharing the data. It teaches them to ask for answers they can check, with the code, assumptions and sources shown. It also covers handing off a whole workflow and then testing whether the result can be trusted.